**A chess student thinks for eight minutes**

Players using a chess-coaching app on Claude Sonnet 5.5 occasionally stare at a position for eight minutes, and the next turn costs far more than the ones before it. Claude's prompt cache, which bills the repeated start of a request (the prefix) at a reduced read rate, lasts 5 minutes by default and has lapsed.

A keep-alive request, also called a pre-warming request, bridges the pause. The app takes its previous Messages API request, sets `max_tokens` to 0, removes `stream` if it was set, and sends it again with the same headers. No byte of the prefix may change. The call renews the cache's lifetime, returns no output, and costs little more than the cache read.

The API rejects it when the request uses `thinking.type: "enabled"`, structured outputs, a forced tool choice, or the top-level `compaction` parameter.